A file upload finishes moments after the application has queued its first `status: "running"` result, before Claude has responded. With async tools in the Claude Messages API, the application should then send the final result alone, in place of both. Had the second result been another running one, the application would take it out and deliver its output once Claude's next response is in `messages`. Keeping both results with no response between them earns the 400 error `each tool_use must have a single result`.